The dcf-model skill in Anthropic's financial-services repository assigns two lighter border weights within its Excel discounted cash flow (DCF) models. Medium borders of 1pt go between sub-sections: Company Details versus Historical Performance, and Growth Assumptions versus EBIT Margin versus FCF (free cash flow) Parameters. Thin borders of 0.5pt go around data tables, specifically the scenario assumption tables (Bear | Base | Bull | Selected) and the matrix of historical versus projected financials.